A translation agency's dashboard shows whether each agent job has finished. To keep it current, the backend asks about every session every few seconds, and nearly all of those checks report no change.

Webhooks in Claude Managed Agents reverse the direction of that traffic. They are notifications sent to your HTTPS endpoint when events happen in your Managed Agents resources. A change in a session's status is one such event.

The agency provides an HTTPS endpoint on its backend to receive the notifications. When a translation session's status changes, a notification arrives there, and the backend can update the dashboard or alert the project manager in response. The repeated status checks give way to a handler that runs when there is something to report.